When a web app using the Zoom Video SDK UI Toolkit needs to switch from one view mode to another, the method to call is `changeViewType()`. Mirroring the user's own video is handled by `mirrorVideo()`, and checking device support is handled by `isSupportCustomLayout()`. In the ui-toolkit skill of the partner-built Zoom plugin, kept in Anthropic's knowledge-work-plugins repository, these appear together as control methods.